A dental-lab order tracker in C# wraps each technician note in a text block for Claude Managed Agents. Its author wrote a small helper only to avoid repeating the line that labels the block as text:

```csharp
new BetaManagedAgentsTextBlock
{
    Type = BetaManagedAgentsTextBlockType.Text,
    Text = note,
};
```

C# SDK v13, the first version to use API version `2026-10-21`, makes the helper pointless and the `Type` line invalid. A `required` property that can hold just one value is now a `JsonElement` that the constructor fills in, as `TextBlockParam.Type` already was. The line has to be deleted.

A class left with a single required property also gains a constructor that takes it, so this beta class can be built in two ways:

```csharp
new BetaManagedAgentsTextBlock { Text = "Hello Claude!" };
new BetaManagedAgentsTextBlock("Hello Claude!");
```